Per-message `effort` (effort set in a system message's `output_config`) is in beta on Amazon Bedrock with two separate model lists. On Claude in Amazon Bedrock it covers Claude Fable 5.1, Mythos 5.1 and Opus 5.5. Through the Bedrock InvokeModel API it covers Claude Opus 5.6, Sonnet 5.6, Fable 5.2, Mythos 5.2, Fable 5.1 and Opus 5.5. InvokeModel requests carry the beta value in the body's `anthropic_beta` array:

```json
"anthropic_beta": ["mid-conversation-output-config-2026-07-01"]
```